**Skills in Claude for Law School Clinics**

Claude for Law School Clinics, the `legal-clinic` plugin in Anthropic's claude-for-legal repository, has 13 skills: cold-start-interview, build-guide, ramp, client-intake, draft, memo, research-start, status, client-letter, supervisor-review-queue, deadlines, client-comms-log and semester-handoff. Two further skills are deprecated and redirect elsewhere. `form-generation` redirects to `/draft`, and `plain-language-letters` redirects to `/client-letter` plus `/status client`.